**Turning an answer into footnotes**

Volunteers at a local-history society draft exhibit captions from online articles, and the editor app must add a footnote with the article title and the quoted passage. So far the developer asks Claude to type quotations in brackets and parses them with a regular expression.

Setting `"citations": {"enabled": true}` on Claude's web fetch tool, where citations are off by default, provides structured data instead. A text block in the Messages API response can hold a `citations` array with entries like this:

```json
{
  "type": "char_location",
  "document_index": 0,
  "document_title": "Article Title",
  "start_char_index": 1234,
  "end_char_index": 1456,
  "cited_text": "..."
}
```

`document_title` and `cited_text` fill the footnote. `start_char_index` and `end_char_index` mark the character range in the fetched text document. Some text blocks carry no `citations` array, so the code should handle both kinds.